**Domain lists in the Claude Managed Agents web tools**

The web tools in the Claude Managed Agents toolset `agent_toolset_20260401` are `web_search` and `web_fetch`, and their configuration accepts an allowed-domain list and a blocked-domain list. These lists limit where an agent can go on the web. A production deployment of a science-standards researcher, for example, can fence it to the standards sites that it should trust. Claude Managed Agents is in beta under the `managed-agents-2026-04-01` header.